**payroll-prep: never estimate a missing clock-out**

The payroll-prep skill in Anthropic's Small Business plugin tells Claude never to fill a missing clock-out with an estimated time. It calls this "the single most damaging thing this skill could do." A filled-in punch yields a paycheck that looks completely normal, so nobody checks it: a low guess means someone worked for free, and a high guess means the owner overpaid and will never know. The skill shows this output as the bad pattern:

```
Marcus, Thursday: 6:40 AM – 3:10 PM (estimated out, matches his usual)
8.0 regular hours
```